One customer of a screenwriting assistant kept a single thread going for an entire script, and then the session ended for good. The developer opens the settings of the self-hosted Claude Managed Agents server, finds no size cap written there, and is puzzled.

A cap can exist without being written. `limits.max_event_read_bytes` (`CMA_LIMITS__MAX_EVENT_READ_BYTES`) is the most bytes of one thread's events that the server reads into memory. When a turn reads a thread larger than that, the session ends permanently. The default, `0`, doesn't mean unlimited: the limit then depends on the container's memory limit.

To see the number in effect, look for the `event read limit` line in the startup log. A custom value should be at least 1 MiB, and raising only this setting can make the server run out of memory, so raise the memory limit for longer sessions.